# Skip issuer metadata validation (MCP Inspector)

**Skip issuer metadata validation** is a checkbox in the MCP Inspector under Server Settings → OAuth Settings, stored as `oauth.skipIssuerMetadataValidation` in the catalog file. It lets OAuth discovery accept authorization-server metadata whose `issuer` differs from the URL it was fetched for, and it is meant for an authorization server you trust. The setting applies to one server at a time, and the Inspector never enables it for you. Only metadata discovery is relaxed: the RFC 9207 `iss` check on the authorization response keeps running. The setting is ignored while **Resource AS Expected Issuer** is set for the server.